**Which limits can you work around by changing models?**

Continuing to work in Claude Code after a subscription limit depends on whether that limit is shared or family-specific. Session and weekly allowances apply to every model together, and no model change unblocks them. An Opus limit blocks only Opus-family requests, and a Sonnet limit blocks only Sonnet-family requests. If the message reads `You've hit your Opus limit`, for example, you can move to a non-Opus model by running `/model`.